**Q: Someone on my team insists Anthropic never published a Compose file for Claude Enterprise MCP tunnels and that Helm is the only route. True?**

**A:** Your teammate's information is out of date. Anthropic publishes a reference Docker Compose file for Claude Enterprise MCP tunnels, and its first published release was 3.0.0, on December 15, 2026. The same release was the first published release of Helm chart 3.

The tunnel stack has two setup paths as a result: Helm, which deploys on Kubernetes, and Docker Compose, which deploys on a Linux host. If you choose Compose, verify the release before you deploy, using the same step as for Helm. Afterward, the image digests in the deployment directory's `.env` file tell you which release the deployment is on.